A `speed: "fast"` request to the Claude API opts into fast mode and can end in one of three general ways. On a supported model it runs at fast speed, and the response's `usage.speed` field is `"fast"`. On a model without fast mode support it returns an error; Claude Opus 4.6 combined with the `fast-mode-2026-02-01` beta header is the special case. When the request goes beyond fast mode's rate limits, ramp limits, or capacity, the reply is a `429` or `529` error.